`agent.custom_tool_use` events in Claude Managed Agents on Amazon Bedrock (beta) do not always include `evaluated_permission`, the field holding a call's permission outcome of `"allow"`, `"ask"`, or `"deny"`. On that platform, the field is present only if one of the agent's custom tools, the tools your application runs itself, sets a `permission_policy`. Without such a setting on any custom tool, the events lack it.